A support operations analyst triages a queue of several hundred tickets with a Python agent, and the partial findings pile up in the conversation. He wants to know where else they could be kept.

In the Claude Agent SDK, the location of intermediate results depends on the approach. For a single agent, they live in Claude's context window. For subagents, which are workers a lead agent spawns, they live in the lead agent's context window. For a dynamic workflow, a JavaScript script that Claude writes and the Claude Code runtime executes, they live in script variables, where plain code can filter them, loop over them, and run verification passes.

For his queue, a dynamic workflow keeps the per-ticket findings in variables rather than in one context window. It requires Claude Code v2.1.154 or later, bundled with `claude-agent-sdk` 0.2.90 and later, and it costs more tokens.